# Decision guide: warn about or refuse unlisted Claude Console organizations

Claude Desktop on 3P with the Claude API lets users choose **Sign in with Claude Console** and select an organization for billing. Two managed keys decide what happens when the selected organization isn't one of yours. `forceLoginOrgUUID` lists organization IDs, and `enforceConsoleSignInOrgList` makes the app enforce that list for Console sign-in.

**Choose the list alone if a record is enough.** `forceLoginOrgUUID` without enforcement blocks no Console sign-in. Claude Desktop 4.16336.0 or later records a warning in `main.log` when the organization is left out, then carries on with the sign-in. On 4.23118.0 and later versions before 5.11492.0, the affected user also sees "Your Claude Console sign-in will stop working after a future update". Updating doesn't stop that sign-in unless `enforceConsoleSignInOrgList` is `true`.

**Choose enforcement if unlisted organizations must be refused.** Put the allowed IDs in `forceLoginOrgUUID` and set `enforceConsoleSignInOrgList` to `true` in the same managed profile. This needs 5.11492.0 or later, so update the whole fleet first. Older versions ignore the key, and older Linux versions treat it as an error in `managed-settings.json`.

**Weigh what enforcement changes for users:**

- Selecting an unlisted organization brings up a message that begins "This computer only allows certain Claude Console organizations."
- A saved sign-in from an unlisted organization no longer starts sessions in the Claude tab or the Code tab.
- Each launch renews every saved sign-in with Anthropic, and a failed renewal means that no session starts.